**Pre-flight checklist for an `agent_with_overrides` request**

Run through these items before creating a Claude Managed Agents (beta) session that overrides its agent's configuration. The examples use the Python SDK with an existing `client`, `agent` and `environment`.

**Is the `tools` list complete?** Nothing is merged. Whatever the override lists is all that the session has, so include the agent's tools that should remain along with any new one.

**Are MCP servers being removed?** An `mcp_toolset` is a `tools` entry that references an MCP server. If one that references the agent's servers is still in the session's effective `tools` (inherited or overridden), clearing `mcp_servers` returns a 400 error. Send a `tools` override without those entries in the same request. This call empties all three list fields together; `skills` is included because clearing `tools` also fails with a 400 while skills are in effect:

```python
bare_session = client.beta.sessions.create(
    agent={
        "type": "agent_with_overrides",
        "id": agent.id,
        "skills": [],
        "tools": [],
        "mcp_servers": [],
    },
    environment_id=environment.id,
)
```

**Does the `model` object stand on its own?** It replaces the agent's `model` wholesale, so `id` has to be restated even when the only aim is to add an inference geo, the geography that serves model requests. This call pins the session to US inference:

```python
us_session = client.beta.sessions.create(
    agent={
        "type": "agent_with_overrides",
        "id": agent.id,
        "model": {"id": "claude-opus-5-6", "inference_geo": "us"},
    },
    environment_id=environment.id,
)
print(us_session.agent.model.inference_geo)
```

**Was the result checked?** The response echoes the pin in `agent.model.inference_geo`, which the last line prints.